`docker compose stop sandbox` stops the sandboxes of a self-hosted Claude Managed Agents stack on Docker Compose before an upgrade. Run it in the old Compose directory, and add `cma-egress` if you use the egress gateway:

```bash
docker compose stop sandbox cma-egress
```

Before running it, let sessions finish, then wait 1 minute longer than `CMA_SANDBOX_MAX_IDLE` in the old `.env` (a 2-minute wait by default) so that idle sandboxes save their memory store files. The rest of the stack stays up because the backup needs its database.